**Publicly shared artifacts and approval prompts**

Public sharing changes how Claude Code treats an artifact, the live page it publishes to claude.ai. Once you have shared the artifact publicly, Claude Code asks at least once per conversation before changing it. It also asks before each reply to a comment on it. These prompts apply outside `bypassPermissions` mode; in auto mode, the classifier performs the review in place of your approval.